**reg-feed-watcher with an empty watchlist**

`reg-feed-watcher`, the feed-checking skill in the regulatory-legal plugin of Anthropic's claude-for-legal repository, tells Claude to stop when the watchlist, the list of regulators to monitor, is empty. Claude's message begins: "The watchlist in your configuration is empty. I can't pull feeds without knowing which regulators to watch." It then asks the user to add at least one regulator, either by running `/regulatory-legal:cold-start-interview --redo` or by editing `~/.claude/plugins/config/claude-for-legal/regulatory-legal/CLAUDE.md`.